**At startup our tool calls the Models API to list what's available, and a nightly job pulls from the Admin API. Do those carry over to Claude on Google's Agent Platform?**

Neither one does. Claude Models on Google Cloud (Google managed), the offering Google operates within Agent Platform, lacks five API endpoints: the Message Batches API, Models API, Admin API, Compliance API, and Usage and Cost API. To see which Claude models a region offers, you can search "Claude" in Model Garden.

While you review the code, look at how it supplies inputs as well. The Files API is unsupported on the Google managed offering, and so are URL sources for images and documents.